Six data types are available when a project defines a field of its own in the Canopy project management specification: text, number, date, select, multiselect and user. The two choice types, select and multiselect, draw their values from an `options` array. People are given one of three roles, namely admin, member or viewer. Both definitions, the per-project custom field and the user, come from prompts/canopy/BUILD_PLAN.md in anthropics/riv2025-long-horizon-coding-agent-demo, a repository that Anthropic has archived.